**Why `read_skill` takes a server and URI instead of a name**

`read_skill`, the loading tool in the illustrative host sketch of SEP-2640 (Model Context Protocol Skills Extension, created 2026-04-23), is keyed by `server` and `uri`. A skill URI supplied by the user, by server instructions or by another skill's `SKILL.md` can therefore be passed straight in, without mapping it back to a display name. A host application that already has a name-keyed loading tool extends it to accept `server` and `uri` rather than adding a parallel tool. For local skills it may reserve a `server` value and pass the `SKILL.md` path as `uri`.